Autocomplete turns up nothing when a C# developer on an elevator maintenance log assistant types `inference_data_privacy`, a name copied from a teammate's Python script that links Claude workspaces to a Google Cloud Storage bucket. The setting exists under a different spelling. It's the workspace setting for Enterprise Frontier Safeguards (EFS, in beta) that holds the bucket choice and the Anthropic Human Review switch, and its name changes with the language:

| Language | Name |
| --- | --- |
| Python | `inference_data_privacy` |
| Java, PHP | `inferenceDataPrivacy` |
| C#, Go | `InferenceDataPrivacy` |

The C# developer therefore looks for `InferenceDataPrivacy`, with a capital first letter, as a Go developer would. Java and PHP start the name in lowercase. Sending these settings in an Admin API Create Workspace request creates a workspace with the bucket already attached.